**Setting the protocol era for an `mcpdo` connection**

An MCP server saved in the catalog can carry its protocol era in the entry's `protocolEra` field. An ad-hoc target passed straight to `connect` is not a catalog entry, and only a command-line flag can set its era. That same flag wins over `protocolEra` when both are present. The eras are the ones that every MCP Inspector client negotiates, the experimental `mcpdo` client included. The flag is `--era`, with the values `legacy`, `auto` and `modern`:

```bash
mcpdo connect my-server --era legacy
```